A graduate student archives every page that Claude reads for his literature review. His script saves everything as `.txt`, and some files open as long runs of meaningless characters.

Those files are likely PDFs. In the beta Claude Messages API, the web fetch tool's `web_fetch_result` block holds a `document` block, and its `source` comes in two forms. A PDF has `type: "base64"` and `media_type: "application/pdf"`. Plain text has `type: "text"` and `media_type: "text/plain"`. Each form has a `data` string. The document also has a `title`, which may be null, and a nullable `citations` configuration whose `enabled` flag defaults to `false`. In Python, with `result` as the parsed `web_fetch_result`:

```python
import base64

doc = result["content"]
name = doc["title"] or "untitled"
src = doc["source"]
if src["type"] == "base64":
    with open(f"{name}.pdf", "wb") as f:
        f.write(base64.b64decode(src["data"]))
else:
    with open(f"{name}.txt", "w") as f:
        f.write(src["data"])
```